**TTFT: what is it?**

The letters stand for time to first token. It is a performance metric for language models such as Claude, and it measures the interval between the model receiving a prompt and generating the first token of its output. A token is the smallest unit a language model works with, such as a word, part of a word, or a character. Because the clock stops at that first token, TTFT describes how soon a response begins and not how long the complete response takes. A lower TTFT means the model gets started on its answer faster.